# Side by side: custom commit rules in the TypeScript and Python Agent SDKs

An agent on the Claude Agent SDK that enforces its own commit format needs the same three options in both languages. It keeps the `claude_code` preset (the Claude Code CLI's system prompt) and puts the rule in `append`, it turns off Claude Code's competing git context through `settings`, and it allows the commit command.

| Purpose | TypeScript (`query()` options) | Python (`ClaudeAgentOptions`) |
| :- | :- | :- |
| System prompt | `systemPrompt` | `system_prompt` |
| Settings keys | `settings`, as an object | `settings`, as a JSON string |
| Allowed commands | `allowedTools` | `allowed_tools` |

TypeScript:

```typescript
options: {
  systemPrompt: {
    type: "preset",
    preset: "claude_code",
    append: "Write commit messages as: <ticket id>: <summary>. Add no trailers."
  },
  settings: { includeGitInstructions: false, attribution: { commit: "", pr: "" } },
  allowedTools: ["Bash(git commit *)"]
}
```

Python:

```python
ClaudeAgentOptions(
    system_prompt={
        "type": "preset",
        "preset": "claude_code",
        "append": "Write commit messages as: <ticket id>: <summary>. Add no trailers.",
    },
    settings='{"includeGitInstructions": false, "attribution": {"commit": "", "pr": ""}}',
    allowed_tools=["Bash(git commit *)"],
)
```

The option names differ by language, but the keys inside `settings` are spelled alike in both, and the Python string holds JSON, so the boolean is lowercase `false`. The two empty `attribution` strings remove the `Co-Authored-By` commit trailer and the pull request footer. Turning off `includeGitInstructions` stops Claude Code's commit workflow instructions from competing with the appended rule. Neither version lists `git diff --staged`, since read-only commands like it need no allow entry.

To verify either version, run it with a prompt such as "Commit the staged changes for ticket PROJ-142" in a repository that has staged changes. Afterwards `git log -1` shows a message with no `Co-Authored-By` trailer at the end.